Organizations that use Microsoft Purview sensitivity labels (MIP) and want to know where Anthropic supports them have a named answer among Claude's plans. Anthropic treats the support as a security and compliance topic, and the product it states supports these Microsoft labels is Claude Enterprise.